**Who can open the files on a shared machine**

Priya manages the computers in a design studio where two employees take turns on one Mac, each with a separate standard login. One of them asks whether the other could browse her conversations with Claude by poking around in the file system.

The studio runs Claude Desktop on third-party (3P), which keeps conversations, settings, and credentials on the device in its application-data directory. File permissions answer the question. Other standard OS accounts on the same machine can't read the files in that directory. On macOS and Linux, the app creates the directory with owner-only permissions. On Windows, the directory takes the permissions of the user's profile.

Priya adds one exception to her answer: administrators can read the files. The colleague with a standard account is locked out, but anyone with administrator rights on that Mac is not.